People who want Claude to sketch and diagram alongside them as they work can find a plugin for that purpose on the Claude marketplace. The entry invites users to "Draw and diagram while you work with tldraw + Claude," under the tagline "Let Claude sketch, draw, and diagram with you." The plugin is tldraw, and its page is claude.com/marketplace/plugins/tldraw.